`on_mention`, the `app_mention` handler in the Claude Cookbook's Python Slack bot for Claude Managed Agents, pulls three things from the Slack event. The thread comes from `thread_ts`, falling back to the event's `ts`. The question is the mention text with its `<@BOTID>` prefix removed. The file is the first attachment, or `None` when nothing is attached.

```python
thread_ts = event.get("thread_ts") or event["ts"]
question = event["text"].split(">", 1)[-1].strip()
slack_file = (event.get("files") or [None])[0]
```